**`tools.agent_toolset_20260401`**

`agent_toolset_20260401` is a block for the `tools` list of the `anthropic_beta_agent` resource in the Anthropic Terraform provider. It has two attributes, and both are optional. `configs` is a list of per-tool configuration overrides. `default_config` is the default configuration applied to all tools in the set. The block can therefore be left empty or carry overrides, as in this example.

```terraform
tools = [{
  agent_toolset_20260401 = {
    configs = [{ bash = { enabled = false } }]
  }
}]
```